When a request reaches Claude Haiku 5.5 with no thinking settings specified, the model still decides whether to think and how much thinking to do. The developer does not need to switch this behavior on, because it is the default for `claude-haiku-5-5`. Anthropic calls the feature adaptive thinking, and `effort` is the parameter that steers it.